**What carries over, and what to unlearn, if you know `advisor_20260301`**

Developers who have used the advisor on the Messages API, where it is the server tool `advisor_20260301`, meet the same idea in Claude Managed Agents (beta): a working model consults another model for guidance. Part of that experience transfers and part of it misleads.

**Keep: your knowledge of valid pairs.** The combinations of agent model and advisor model that Managed Agents accepts mirror the executor-advisor table of the Messages API tool.

**Unlearn: the advisor as a tool definition.** In Managed Agents the advisor is a member of the agent's `multiagent` block:

```json
{
  "type": "multiagent_20261001",
  "advisor": {"type": "enabled", "model": "claude-opus-5-6"}
}
```

This block leaves `subagents` and `workflows` at their default, which is on.

**Unlearn: tuning fields.** The `advisor` member has two fields in total, `type` and `model`. `max_uses`, `max_tokens` and `caching` do not exist on it.

**Unlearn: looking for a result block.** The Messages API returns advice in `advisor_tool_result` blocks. Managed Agents has no such block for its advisor. Each consultation runs on a separate advisor thread, and the advice reaches the session's primary thread as an `agent.thread_message_received` event.

**Learn: thread status says nothing about delivery.** The advisor thread reports `session.thread_status_idle` and then `session.thread_status_terminated`, and it is tempting to read either as a signal that the advice has landed. Neither carries that meaning, because the `agent.thread_message_received` event may follow them. Client code that needs to know whether advice was delivered should react to the message event itself and keep accepting it after the advisor thread has ended.